**What exactly should the block look like when I send invalid streamed tool input back to the Claude API?**

Use a `tool_result` content block with `is_error` set to `true`. Its `content` is a single-key object, `{"INVALID_JSON": ...}`, that holds the raw input and has been serialized to a string:

```json
{
  "type": "tool_result",
  "tool_use_id": "toolu_01A09q90qw90lq917835lq9",
  "is_error": true,
  "content": "{\"INVALID_JSON\": \"<the unparseable input you received>\"}"
}
```

The escaped quotes show that `content` is a string here, not a nested object. You need this shape when fine-grained tool streaming, enabled through `eager_input_streaming` on a user-defined tool, produces invalid or incomplete JSON. It doesn't apply to a strict tool call whose block stays open.